# Code review: operations update for Claude Code 2.1.352

A platform team submitted this change to the script that scans its self-hosted runner log, ahead of adopting the December 17, 2026 release.

```diff
- grep -E 'may be severed|NOT reaching the child' runner.log
+ grep -E 'NOT delivered|never acked' runner.log
```

**Comment 1: correct strings, incomplete match.** The release did remove both old phrases as a breaking change, so the former alert would never fire again. The replacements belong on `WARNING` lines, so filter for that too:

```
grep WARNING runner.log | grep -E 'NOT delivered|never acked'
```

**Comment 2: more warnings are worth watching.** The runner also started logging warnings when `managed-mcp.json` is broken, when managed settings are invalid, when a host's MCP server fails or needs a sign-in, and when `settings.json` contains `mcpServers`. That last key is ignored in `settings.json`.

**Comment 3: remove XAA leftovers.** Search the setup scripts for `CLAUDE_CODE_ENABLE_XAA`, `claude mcp xaa`, `--xaa`, `oauth.xaa` and `xaaIdp`. That experimental MCP sign-in was taken out, and the affected servers moved to normal OAuth sign-in through `/mcp`.

**Comment 4: check the proxy in the same change.** Proxy rules should match `/v1/messages` as a prefix. The release sent some model requests to paths under `/v1/messages/` for Pro, Max and Ultra sessions with custom certificate or TLS settings. It announced the same for all paid subscriptions behind a proxy or custom CA, starting January 5, 2027 or later.